The `new <slug>` subcommand of the corporate-legal `matter-workspace` skill, in Anthropic's claude-for-legal repository, finishes with three file steps after its intake interview. Claude writes `matter.md` from a template, seeds `history.md` with a single "Opened" entry and creates an empty `notes.md`. It is told not to switch to the new matter automatically, and instead asks: "Want to switch to `<slug>` now? (`/corporate-legal:matter-workspace switch <slug>`)"